Why would a stargazing assistant never condense its chats? The developer's trigger adds `input_tokens` and `output_tokens` after each Claude response and fires above a limit, yet it has stayed silent since he started caching the conversation.

Prompt caching changes what the first number means. With caching, `usage.input_tokens` counts only the tokens after the last cache breakpoint, so the cached part is missing from his total. A trigger for on-demand compaction (the beta Claude API feature, header `compact-2026-09-04`, that summarizes a conversation when the application requests it) has to add the two cache fields. In Python:

```python
u = response.usage
conversation_tokens = (
    u.input_tokens
    + u.output_tokens
    + u.cache_read_input_tokens
    + u.cache_creation_input_tokens
)
```

He can also measure the size another way, by sending the same messages to the token counting endpoint. Either figure is then compared with a limit below the model's context window.